The protocol template in the clinical-trial-protocol skill of Anthropic's anthropics/healthcare repository, FDA-Clinical-Protocol-Template.md, tells protocol writers to identify where the reference safety information comes from when judging whether an adverse event is expected. Its examples are the Investigator's Brochure (IB) and approved labeling. The template also sets the basis for the judgment: expectedness depends on awareness of adverse events previously observed, not on what might be anticipated from the properties of the study intervention.